**Decision guide: does the Pyvar Operational Risk plugin cover your task?**

This guide matches common operational-risk tasks against what the Claude marketplace listing for Pyvar Operational Risk says the plugin provides.

**Do you need a capital or loss figure?** The plugin's skill includes Basel SMA capital (SMA stands for standardised measurement approach). It also covers the loss distribution approach, written "LDA/AMA" in the listing, together with OpVaR. AMA is the advanced measurement approach, and OpVaR is operational value at risk.

**Are you scoring assessments or watching indicators?** RCSA scoring is named among the functions, as is KRI breach detection. RCSA is short for risk and control self-assessment, and KRI for key risk indicator.

**Is the work about scenarios or the control environment?** Scenario analysis is included, and so is BEICF, the abbreviation for business environment and internal control factors.

**Does it concern a technology-related risk type?** The listing's summary of the 44 functions ends with "cyber/model/IT risk", so cyber, model and IT risk all fall within the stated scope.

**What do you get if the answer is yes?** Pyvar Operational Risk ships one skill, `pyvar-operational-risk`, and all 44 operational-risk functions are run through it. The listing states that the skill runs them on the live pyvar.com API.

**Where is it found?** The plugin's page is claude.com/marketplace/plugins/pyvar-operational-risk, which shows an "Add to Claude" button.